**Retrieving survey answers, instances and details from Zoom**

Fetching a survey's answers, its instances or its info, or fetching the surveys themselves, is done with `GET` calls in the Zoom Accounts API.

```http
GET https://api.zoom.us/v2/surveys/{surveyId}/answers
GET https://api.zoom.us/v2/surveys/{surveyId}/instances
GET https://api.zoom.us/v2/surveys/{surveyId}
GET https://api.zoom.us/v2/surveys
```

Read from top to bottom, the operation IDs are `getSurveyAnswers`, `getSurveyInstancesInfo`, `getSurveyInfo` and `getAccountSurveys`. The rest-api skill of the partner-built Zoom plugin (knowledge-work-plugins repository) groups these four operations under the tag named Survey Management.